A seasonal retailer that sent heavy traffic to a Claude model in December and little in January can't count on resuming at its December volume. On the Claude API, the ramp limit that caps growth in token usage comes back down after a period of lower usage. The decline has a lower bound, even if the retailer stopped calling the model altogether. That bound differs from model to model, can change, and is known as the starting amount.